**Computing `task_budget.remaining` after compaction**

`task_budget.remaining` tells the Claude API where an advisory token countdown should resume once client code has compacted the history, for instance by summarizing it. Compute it as `total` minus the usage of all messages removed from the history so far. Anything still present in the messages you send stays out of the subtraction, including a summary you added, because the server counts those tokens itself. Task budgets are in beta under the header `task-budgets-2026-03-13` and work on supported models such as `claude-opus-5-6`.